**Delete file and Delete project document**

Delete file is a single Claude Compliance API endpoint that permanently deletes both chat files and project files for Claude Enterprise organizations. Delete project document is its counterpart for a project's plain-text documents, and it permanently deletes one document by ID. These two, like Delete chat and Delete project, follow the same `DELETE` request pattern, and only the URL changes. Each call sends a Compliance Access Key with `delete:compliance_user_data` in these headers:

```bash
-H "x-api-key: $ANTHROPIC_COMPLIANCE_ACCESS_KEY" \
-H "anthropic-version: 2026-10-21"
```